**Q: I'm new to the Claude API. I need answers I can load straight into my app as JSON, not paragraphs. How do people do that?**

One approach is tool use. A tool is a definition you send with the request, and its `input_schema` describes the shape of the data it accepts. Describe your desired output as that schema, ask Claude to use the tool, and read the arguments it fills in. The result is structured JSON that your application can easily parse.

The Claude Cookbook recipe "Extracting structured JSON using Claude and tool use" (published April 3, 2024) shows this with the Anthropic Python SDK and `claude-haiku-5-5`. Its tasks include sentiment analysis, text classification and extracting a character's characteristics from a description.